# Recognition first, permission second

Every call to the Claude Compliance API raises two questions about the credential: whether the key is accepted at all, and whether it may do what the request asks. The HTTP status shows which question failed.

Two key types are relevant. A Compliance Access Key begins with `sk-ant-api01-`, and an Admin API key begins with `sk-ant-admin01-`. When a key of either type fails to authenticate, the response is 401 Unauthorized. When the key is valid but carries no scope that the endpoint accepts, the response is 403 Forbidden. A scope is a named permission on the key, such as `read:compliance_activities`. A request that has no key, or that has a key of some other type, receives a 404 (Request not authenticated). That 404 rule covers every endpoint except organization settings and Security posture.

A scope failure explains itself in the error body:

```json
{
  "error": {
    "type": "permission_error",
    "message": "Missing required scopes. Got: ['read:compliance_activities'] Needed one of: ['read:compliance_user_data', 'read:org_audit']"
  }
}
```

The list after `Got:` is what the key in `x-api-key` holds. The list after `Needed one of:` appears on read endpoints and offers alternatives, so a single match is sufficient. Delete endpoints use the label `Needed:` and name the scope they require. These labels let an engineer compare the key with the endpoint without opening the Claude Console or claude.ai.

Closing the gap takes a new credential. The scopes of a Compliance Access Key are set when it is created and cannot be edited afterward, so every scope the integration needs has to be selected at that moment. A key that turns out to be one scope short is replaced with a new key that includes it.